Bidding opens tomorrow at an auction house, and the signature check on the lot-catalog connection just failed. The developer's instinct is to start over and update his notes with whatever the values file says now.

For a Claude Enterprise MCP tunnel using your own new certificate authority (CA), a failed `openssl verify` calls for a narrower response. Revoke nothing. Correct any setup error, then repeat the step that issues a server certificate from the new CA. While repeating it, don't overwrite the old Secret name in your records, since `certificates.caSecret` already holds a newer name.

On Helm, once the check prints `OK` and the deployment restarts, wait for the rollout to end. Then confirm in each cluster that no old pod appears here:

```bash
kubectl -n mcp-tunnel get pods -l app.kubernetes.io/component=gateway
```